Grace leads a small team that runs a recipe-planning agent. A teammate summarized the agent's saved notes as "Grace's stuff, do not touch", assuming only humans would ever see those words.

The agent reads them too. A memory store's `description`, returned in `items` by the `anthropic_beta_memory_stores` data source of the Anthropic Terraform provider (public beta), is included in the agent's system prompt when the store is attached. It should therefore be worded to be useful to the agent, for example by saying what the store contains. The field is free text of up to 1,024 characters, and it is an empty string when unset, so Grace can find stores that lack one:

```hcl
data "anthropic_beta_memory_stores" "all" {}

output "undescribed" {
  value = [for s in data.anthropic_beta_memory_stores.all.items : s.name if s.description == ""]
}
```